Where should a camera-rental shop begin when its Claude-powered gear advisor costs too much? The answer hangs on one question: does the shop have an eval, a repeatable test that measures the quality of the advisor's answers?

If it does, the fitting procedure is an eval-driven search whose goal is lower cost at equal-or-better quality. That search assumes there is something to measure against. It checks prompt-caching health first, audits the prompt and request configuration, and then explores model and effort combinations.

If it does not, the shop follows the no-eval checklist in this order:

1. Caching
2. Input trim
3. Agent-loop hygiene
4. Output
5. Batch
6. Effort
7. Model last

This shop has only a few spot checks by staff, so the checklist applies. Changing the model waits until the end, because without an eval it is the riskiest change.